# Support reply: "Our read-only store was modified by the agent"

**Ticket.** We run Claude Managed Agents (beta) in a self-hosted sandbox. The memory store "User Preferences" is attached with `access: "read_only"`, yet this `bash` call from the agent went through:

```bash
echo "Prefers short answers" >> /mnt/memory/user-preferences/style.md
```

Is the store damaged? We plan to mount a read-only volume there.

**Reply.** Your store is intact. What changed is the copy that your worker downloaded into the sandbox. On disk, `read_only` is enforced by two tools, `write` and `edit`. Shell commands fall outside that check, as do custom tools and MCP servers you serve from the sandbox. They can rewrite the files, but their changes never travel to the store.

The appended line will stay in `style.md` until either of these happens:

1. Someone gives that memory a new version in the store, and the worker's next sync writes it over the file.
2. The worker finishes with the session and removes the whole directory.

Until then, the local file includes the extra line.

Please drop the volume plan. Mounting a volume puts a directory at the store's path, and the worker fails the work item whenever something already exists at that path. The session would fail instead of gaining protection.

The supported fix is in the agent's tool set, and it has two parts that both need to be in place. Disable the `bash` tool for this agent. Then make sure it has no custom tool and no MCP server that writes to the sandbox's filesystem. Turning off `bash` while keeping a file-writing custom tool leaves the local copy open to change.